**Coming from raw HTTP, where I wrote the request body by hand. Where do the model, the prompt and the token limit go in Anthropic's Java library?**

All three go on the `MessageCreateParams` builder, one method each. In the Anthropic Java SDK, `.maxTokens(1024L)` sets the token limit, `.addUserMessage("Hello, Claude")` adds the user turn, and `.model(...)` selects the model using a constant from the `Model` class, such as `Model.CLAUDE_OPUS_5_6`. Calling `.build()` at the end turns the builder into the parameters object.

```java
import com.anthropic.models.messages.MessageCreateParams;
import com.anthropic.models.messages.Model;

MessageCreateParams params = MessageCreateParams.builder()
    .maxTokens(1024L)
    .addUserMessage("Hello, Claude")
    .model(Model.CLAUDE_OPUS_5_6)
    .build();
```

Building the object only describes the request. To send it to the Claude API, pass it to `client.messages().create(params)` on your `AnthropicClient`.